**Comparison: five Claude API beta errors whose message names the problem**

Five HTTP 400 errors in the Claude API beta come with a message that names the thing at fault. They differ in cause and in what the message names.

| Error code | Cause | The message names | Details object |
|---|---|---|---|
| `external_key_not_found` | The organization has no active External Key with this ID. | The field | `BetaExternalKeyNotFoundErrorDetails` |
| `external_key_provider_mismatch` | The External Key is held by a key management service that the endpoint does not take. | The field and the service the endpoint takes | `BetaExternalKeyProviderMismatchErrorDetails` |
| `gcp_project_not_verified` | The organization has not proved that it owns the Google Cloud project that holds the key or bucket. | The field | `BetaGCPProjectNotVerifiedErrorDetails` |
| `region_not_supported` | The request names a region code that the control does not take from this organization. | The field | `BetaRegionNotSupportedErrorDetails` |
| `organization_not_enrolled_in_beta` | The beta that the endpoint requires is not enabled for the organization. | The beta value | `BetaOrganizationNotEnrolledInBetaErrorDetails` |

Four of the five messages name a field. The enrollment error is the exception, since its message gives the beta value. The provider mismatch message gives two pieces of information, the field and the key management service that the endpoint accepts. Each of these five details objects contains only `error_code`, so the field, service or beta value is found in the message.